**List Models on Claude Platform on AWS**

Claude Platform on AWS serves the List Models endpoint at `https://aws-external-anthropic.$AWS_REGION.api.aws/v1/models`, with the AWS region in the hostname. The request is signed with AWS SigV4: curl's `--aws-sigv4` option names the region and `aws-external-anthropic`, and `--user` supplies the access key ID and secret access key. Headers carry the API version, the AWS session token and the workspace ID:

```bash
curl https://aws-external-anthropic.$AWS_REGION.api.aws/v1/models \
    -H 'anthropic-version: 2026-10-21' \
    --aws-sigv4 "aws:amz:$AWS_REGION:aws-external-anthropic" \
    --user "$AWS_ACCESS_KEY_ID:$AWS_SECRET_ACCESS_KEY" \
    -H "x-amz-security-token: $AWS_SESSION_TOKEN" \
    -H "anthropic-workspace-id: $ANTHROPIC_AWS_WORKSPACE_ID"
```